**Q: Our oncall-kit channel's status report hasn't posted anything all day. I assume it's broken?**

Silence doesn't indicate that. The weather routine in Anthropic's oncall-kit is a scheduled status report, and in channels that run it, it posts only when something on a fixed event list happens: no event, no post. ONBOARD.md says silence means "nothing you care about changed", not "the routine is down". The full report still updates every cycle at the link pinned in the channel.

If you believe a post should have fired and didn't, the kit treats that as a gate-list bug, meaning a problem with the list of events that trigger posts. Raise it, and the gate list gets amended by pull request, like any other playbook.